# Choosing among Claude's security tools: a decision guide

Several Anthropic tools look for vulnerabilities, and two of them share the name Claude Security. Start from what you need.

**"I want problems caught while Claude Code is writing the code."** Use the security guidance plugin. It is the in-session tool: it reviews code as Claude writes it, and common vulnerabilities are fixed before that session ends.

**"I want a thorough scan of my repository, or of one diff, when I ask for it."** Use the Claude Security plugin in Claude Code. Multiple agents scan the target, and you get independently reviewed findings along with patches that you apply yourself.

**"I want that deep scan on pull requests."** Add the Claude Security plugin's GitHub Actions job, which runs a multi-agent scan of the pull request's changes. Choose it only if you trust everyone who can push to the repository. If the repository is public, the review, the job summary, or the report artifact can disclose a live vulnerability, so scan in your session to keep findings private.

**"I want a service that watches our repositories."** That is the managed Claude Security product, a hosted scanning service that monitors connected repositories. It is available on the Enterprise plan and is a different thing from the plugin.

**"My organization already has the managed product, and I want its results where I work."** Enter the plugin's command in a Claude Code session:

```
/claude-security:hosted
```

It shows the managed product's findings in the session. First read the requirements and the risks that the plugin publishes under the heading "Findings from hosted Claude Security" in the `anthropics/claude-plugins-official` GitHub repository.